An administrator's token for a self-hosted Claude Managed Agents server can go to more parties than the person at the keyboard while the console is being tried on Docker Compose. Machines on your network can obtain one under some Docker Engine releases before 28.3.3, and so can the agent's sandbox containers when the stack runs on Docker Desktop. Reaching the sign-in service is all it takes, which is why only throwaway data belongs in this setup. The component responsible is the mock sign-in provider, enabled through `docker-compose.oidc.yml`.